While writing callbacks that run before and after her Python agent uses a tool, Amara keeps misspelling keys in the data passed to them. Her editor offers no suggestions, so she keeps a handwritten list of field names beside her keyboard.

Those callbacks are hooks, and the Claude Agent SDK for Python provides types for their input. Version 0.1.3 added strongly typed hook inputs built with TypedDict, Python's way of declaring the keys and value types of a dictionary. They include `PreToolUseHookInput`, `PostToolUseHookInput` and `UserPromptSubmitHookInput`, among others. From that release, hook callbacks received fully typed input parameters, with better IDE autocomplete and type safety. Amara moves to 0.1.3 or later and annotates each callback's input with the matching type, such as `PreToolUseHookInput` for the one that runs before a tool call.